The best-practices guide for the earnings-analysis skill, part of the earnings-reviewer plugin in Anthropic's anthropics/financial-services repository, offers a rule of thumb on price targets (PT): "If estimates change >5%, usually PT changes too". An unchanged price target should be explicitly maintained in the report. The guide also asks that an earnings update explain its valuation methodology, confirm or change the rating with a clear rationale, and connect the quarter's results to the investment thesis.